**My nightly Claude Managed Agents run escalates overdue tickets and also writes a summary report that it emails to the team. Outcome or plain message?**

Use an outcome. In Managed Agents (beta), a session or scheduled run whose work is changing records in outside systems, such as filing, escalating or closing tickets, starts with `user.message`. One that produces an artifact, such as a report, a dataset or a PR, starts with `user.define_outcome`, the event that sets a task and a rubric for grading. Emailing or posting the artifact afterward doesn't remove the outcome. Your run does both kinds of work, and in that case the artifact decides. Were you to drop the report and keep only the escalations, `user.message` would be the right start.